A co-browsing demo that collapses everything into a single generic "session" user leaves out how real operations work, because real sessions involve a customer who starts first and an agent who joins second. Such a demo counts as incomplete for real cobrowse operations according to the zoom-cobrowse-sdk skill, which covers the Zoom Cobrowse SDK within the partner-built Zoom plugin in the anthropics/knowledge-work-plugins repository. Separate customer and agent roles are what the skill expects.